**Q: Paycor WISE Assistant plugin for Claude: just one skill for asking questions, right?**

No, it includes three skills. A skill here is a named part of the plugin meant for a particular kind of request. The Paycor WISE Assistant listing in the Claude plugin marketplace names these:

- `ask-wise` is for HR, payroll, benefits, time or employee-data questions that should be answered from the user's Paycor data.
- `send-excel-data-to-wise` is for sending data from an open workbook to WISE, and it is only for Claude for Excel.
- `upload-to-wise` is for putting a document into the user's Paycor records.

Question answering is the job of `ask-wise`, while the other two skills send workbook data or documents in.